A farmers' market manager has her vendor application form finished. Now she is thinking about a scannable code for the poster at the gate, a snippet for the market's website and an agreement for vendors to sign. She wants to know whether the form tool she uses in Claude lists anything beyond forms and their responses.

It does. The Jotform connector for Claude names six such tools in its marketplace listing:

```
create_app
edit_app
download_app_mobile_export
create_sign_document
generate_qr_code
get_embed_code
```

By name, `generate_qr_code` lines up with her poster, `get_embed_code` with her website and `create_sign_document` with the vendor agreement. The other three, `create_app`, `edit_app` and `download_app_mobile_export`, refer to apps. Jotform's listing gives these six as names without descriptions or parameters, so it does not spell out what each one accepts or returns.